**`PreToolUse`, `PostToolUse` and `PostToolUseFailure`**

`PreToolUse`, `PostToolUse` and `PostToolUseFailure` are hook events in the Claude Agent SDK, available in both Python and TypeScript. A hook is a callback that the SDK runs when its event occurs. `PreToolUse` fires on a tool call request and can block or modify that call, which makes it the place to stop dangerous shell commands. `PostToolUse` fires once a tool call succeeds, so it can log file changes to an audit trail. `PostToolUseFailure` fires when tool execution fails and serves to handle or log tool errors.